**`cache_creation_input_tokens` and `cache_read_input_tokens` as monitoring fields**

`cache_creation_input_tokens` reports new tokens written to the Claude prompt cache, while `cache_read_input_tokens` reports tokens retrieved from it. Both appear in the usage portion of a Messages API response and are the fields for tracking how effective a caching strategy is. The Python SDK prints them along with the rest of the usage data:

```python
import anthropic

client = anthropic.Anthropic()
response = client.messages.create(
    model="claude-opus-5-6",
    max_tokens=1024,
    cache_control={"type": "ephemeral"},
    system="<long, reusable instructions>",
    messages=[{"role": "user", "content": "List the key points."}],
)
print(response.usage.model_dump_json())
```